**After editing a skill on an MCP server being tested**

Suppose loading `/docs:<skill>` in Claude Code reported a failed check, and the developer has corrected the skill on the MCP server named `docs`. Two actions follow any such fix or edit. The server gets restarted. Back at the Claude Code prompt, the developer types the command below, picks **docs**, and chooses **Reconnect**.

```text
/mcp
```